**I always figured it's all or nothing: either the AI does a job or I do it myself. Where would something like personalized follow-up emails land?**

There is a middle category, and personalized follow-up emails are one of its examples. Claude Academy's AI Fluency for Small Businesses course calls it "AI can assist, human decides". It covers tasks where AI can draft, prepare or organize the work, but a human reviews it before anything is sent. So AI drafts the follow-up email, and you read it and decide whether it goes out. Summarizing customer feedback is the course's other example. The category sits between "AI can handle" and "Human should handle" in the course's three-way sorting of business tasks.